**Q: I was told MCP resources can only send back text. Is that right? And how would the client know what format it's getting?**

That's mistaken. A resource on a Model Context Protocol (MCP) server can return any type of data, including strings, JSON and binary.

To signal the format in the MCP Python SDK, set the `mime_type` parameter of the `@mcp.resource()` decorator. It gives clients a hint about the kind of data being returned. Use `application/json` for structured JSON data and `text/plain` for plain text content. For other formats, any other valid MIME type works.

This resource, for instance, marks its list of document names, taken from the server's `docs` collection, as JSON:

```python
@mcp.resource(
    "docs://documents",
    mime_type="application/json"
)
def list_docs() -> list[str]:
    return list(docs.keys())
```